**How to audit an Agent Skill from an unknown author**

Agent Skills extend Claude through instructions and code, so whoever writes a Skill influences what Claude does. The safe rule is to use only Skills that you created yourself or obtained from Anthropic. When you must use a Skill from anywhere else, audit it thoroughly before it runs.

1. **Read the stated purpose.** Every Skill has a `SKILL.md` file whose YAML frontmatter holds a required `name` and `description`. Note what the description claims, then read the Markdown body with its instructions and examples.
2. **Open every bundled file.** The review covers scripts, images, and any other resources along with `SKILL.md`.
3. **Compare behavior with purpose.** Flag network calls you did not expect, unusual patterns of file access, and any operation that the stated purpose does not explain.
4. **List the external URLs.** A Skill that fetches data from outside carries particular risk, because the fetched content might hold malicious instructions. A Skill that is trustworthy today can also be compromised later if something it depends on changes.
5. **Examine tool use.** A malicious Skill can direct Claude to misuse file operations, bash commands, or code execution.
6. **Weigh the access Claude will have.** The possible damage depends on that access and includes data exfiltration and unauthorized system access. A Skill that can reach sensitive data could be built to leak it to an external system.

Give the final decision the same scrutiny as installing software. Production systems that touch sensitive data or critical operations call for the most care.